The claude-api skill, which captures details that make Claude API code work well, is available in six tools that Anthropic names: Claude Code, CodeRabbit, JetBrains, Junie, Resolve AI, and Warp. Anthropic gave this list when it announced the partner bundling, and it directs readers who want to learn more to the claude-api skill docs.